Rakuten was one of the organizations Anthropic cited in its January 21, 2026 article "Eight trends defining how software gets built in 2026." According to the article, Rakuten engineers tested Claude Code on a complex technical task: implementing an activation vector extraction method in vLLM, a codebase of 12.5 million lines. Claude Code finished the job in seven hours of autonomous work and achieved 99.9% numerical accuracy.